**`Events.ListAutoPaging` with empty `BetaSessionEventListParams` (Go SDK, beta)**

Given a context, a session ID and `anthropic.BetaSessionEventListParams{}`, `client.Beta.Sessions.Events.ListAutoPaging` returns an iterator over the events of a Claude Managed Agents session. Further pages are fetched by the iterator itself as the loop advances. Each event exposes `Type` and `ID`. The call yields only the iterator, and errors are read from `iter.Err()` once the loop has ended.

```go
iter := client.Beta.Sessions.Events.ListAutoPaging(ctx, session.ID, anthropic.BetaSessionEventListParams{})
for iter.Next() {
    event := iter.Current()
    fmt.Printf("%s: %s\n", event.Type, event.ID)
}
if err := iter.Err(); err != nil {
    panic(err)
}
```